To get a record of Anthropic employees' views of covered content across every workspace in a Claude Platform organization, start with the Anthropic account representative. The request goes to an eligibility review, in which Anthropic checks the organization against its criteria. If they are met, Anthropic switches the capability on organization-wide, and events can be read through the Compliance API. This is the request path for Access Transparency.